Two colleagues at a landscaping firm both struggle to get useful help from AI. Dev has twenty years of planting experience but little idea what the tools can do, so he rarely hands anything over. Lena follows AI closely but is new to the trade, so she can't tell which decisions need a seasoned eye. The AI Fluency framework, taught in Claude Academy's AI Fluency Framework Foundations course, explains why each is stuck. Effective Delegation, the competency of deciding how to distribute work between yourself and AI, requires both domain expertise (expertise in your own field) and an understanding of AI capabilities. The framework treats Delegation as essential for working effectively and efficiently with AI systems. Dev therefore needs to build his understanding of what AI can do, while Lena needs to deepen her knowledge of landscaping.